The restock skill in Anthropic's Small Business plugin tells Claude not to pay anything during a run. Purchase orders are staged, not paid. Payment belongs to a different command in the plugin, `/pay-the-bills`, which comes into play when the vendors' bills land. That command runs the match of the bills, the cash check and the payment gate, the approval point for payment.